A finance team lead is comfortable letting software answer quick questions. She hesitates over letting it work unattended on a long, multi-step job, and she wants words for why the second case worries her more.

Anthropic's case study on Atlassian supplies them. It says trust in agents is hardest to earn where the work is most valuable, on complex, long-running tasks, because a wrong answer compounds the longer an agent works. It lists three things that trust hinges on: how agents are deployed, what they can access and what they return. Until agents earn that trust, customers won't hand them the work worth automating. Sherif Mansour, Atlassian's Head of AI, put it this way: "Scale, complexity, and trust seem to be the three biggest themes that keep coming up over and over again."